The built-in browser is where Claude browses inside the side panel of the Claude desktop app. It uses accounts that users sign in to within that browser, or accounts that they import. There is nothing to install for it, but the desktop app needs to be open and online. On Team and Enterprise plans it is one of two browsers that an organization can turn on, the other being the Claude in Chrome extension.